**What `memory_precondition_failed_error` leaves out**

`memory_precondition_failed_error` is the HTTP 409 error that the beta Memories API for Claude Managed Agents memory stores returns when a request's precondition doesn't hold. The error doesn't include the memory's current state. Before retrying, the caller should retrieve the memory to see its current content and its `content_sha256`, the hash of that content:

```
GET /v1/memory_stores/{memory_store_id}/memories/{memory_id}
```